**Q: If a law firm blog says the FTC just issued something, can I rely on that when it shows up in my reg-feed-watcher digest?**

Not on its own. The source catalog for the reg-feed-watcher skill, part of the regulatory-legal plugin in Anthropic's claude-for-legal repository, says to treat content from secondary sources and aggregators as "leads, not authority." A secondary source is a commentator, aggregator or law firm summarizing what a regulator published. When one of them says "the FTC issued X," the instruction is to find X on ftc.gov and then rely on that primary document. Items pulled from these feeds are tagged `[secondary source]` in the digest, so a reviewer can see which entries still need tracing back to the regulator.